Readers of a developer newsletter can question a research bot about new tools. It runs Claude Fable 5.1 at the `low` effort level with a search tool, yet when a reader names a build tool the model half knows, it gives a confident, stale answer without searching.

At `low` effort, Claude Fable 5.1 searches less than Claude Fable 5. A system prompt addition can help by separating recognition of a name from knowledge of its current state:

```text
When a query centers on a name you do not confidently recognize, or recognize from a fast-moving area like AI models and developer tools where the landscape shifts within months, the name itself is the thing to verify: search before answering, and include the name as the user wrote it in at least one query alongside any reformulations. This holds even when you have some background on it — partial background is exactly what makes an out-of-date answer sound authoritative, so familiarity is not a reason to skip the search.
```

Reformulated queries remain allowed, provided one keeps the reader's exact wording of the name.